**Q: If people send corrections to a claude-tag-oncall postmortem, I expect we end up with v1, v2 and v3 posted in the channel?**

No, there are no extra copies. The `incident-postmortem` skill edits the postmortem in place as corrections come in. By default the postmortem is pinned as the incident's final pinned post, replacing the investigation status pin.

Two exceptions apply. If the person asks not to pin it, the pin is skipped. And when the person or the team's conventions keep write-ups somewhere else, the postmortem is written there and only a link is posted in the incident channel.